The signal for a founder to pivot is evidence, turned up through research and structured adversarial thinking, that the idea needs revising. AI can help produce such evidence, because it is as thorough at pressure-testing an idea as at validating it. Directing the tool against one's own idea is the remedy that Anthropic's Founder's Playbook, a guide to building an AI-native startup, prescribes for the confirmation bias that AI strengthens during the Idea stage.